**Re-downloading the whole remote session list every hour feels wasteful**

*Compliance API. We list all remote sessions, diff them locally, and throw most of it away. Is there a server-side way to skip the idle ones?*

There has been since December 3, 2026, when the Compliance API's remote session list gained the ability to return only sessions with activity since a time you give. Set `order_by=updated_at` and pair it with one of two time filters, `updated_at.gte` or `updated_at.gt`:

```
order_by=updated_at&updated_at.gte=<time>
order_by=updated_at&updated_at.gt=<time>
```

Use the time of your previous run as the value, and the hourly job receives the sessions that were active since then. The ordering parameter and the time filter are used together.